# Briefing: creative freedom and its limit in canvas-design

**Subject.** The canvas-design skill, one of the skills for Claude that Anthropic publishes in the GitHub repository anthropics/skills, directs the creation of static visual art. Several of its instructions protect room for creative judgment, and one sets a firm boundary on it.

**Freedom from templates.** The first thing Claude is told to create is a design philosophy, which the skill defines as an aesthetic movement and distinguishes from layouts or templates. It is meant to be interpreted through form, space, color, composition, images, graphics, shapes and patterns, with text kept minimal and used as a visual accent. The skill likens writing it to drafting a manifesto for an art movement, with the artwork made in the following phase.

**Freedom relative to the request.** What arrives from the user is described as subtle input or instructions. Claude should take it into account and build on it as a foundation, but the skill says of this input that "it should not constrain creative freedom."

**Freedom for the second stage.** The philosophy is handed to what the skill calls "the next Claude", which expresses it visually. The guideline "Leave creative space" asks the writer to stay specific about the aesthetic direction while being concise enough that this next stage can make interpretive choices of its own, again at a very high level of craftsmanship.

**The limit.** The freedom does not extend to other people's art. The skill's description reads: "Create original visual designs, never copying existing artists' work to avoid copyright violations."